# Upgrade checklist: Claude Code defaults that shifted in 2.1.129 and 2.1.133

Several behaviors in Claude Code changed direction within a few days in May 2026. Check these four when moving up from 2.1.128 or earlier.

- [ ] **Do new worktrees need your unpushed commits?** A git worktree is a second working directory on its own branch. From 2.1.128, the `EnterWorktree` tool branched from local `HEAD`. Version 2.1.133 (May 7, 2026) added `worktree.baseRef`, and its default, `fresh`, moved that base back to `origin/<default>`. Set `worktree.baseRef: "head"` to keep unpushed commits. The setting also governs `--worktree` and agent-isolation worktrees.

- [ ] **Does your `/model` picker depend on a gateway's list?** In 2.1.126 through 2.1.128, Claude Code discovered models automatically from a gateway's `/v1/models` endpoint. Version 2.1.129 (May 6, 2026) made discovery opt-in:

  ```bash
  export CLAUDE_CODE_ENABLE_GATEWAY_MODEL_DISCOVERY=1
  ```

- [ ] **Do you expect Ctrl+R to stay within one project?** With 2.1.129, the history picker's default became a search of every prompt across all projects, as it had been before 2.1.124. Ctrl+S narrows it to the current project or session.

- [ ] **Do your plugin manifests declare `themes` or `monitors` at the top level?** Version 2.1.129 asked for both under `"experimental": { ... }`. Top-level declarations continued to function in that release, although `claude plugin validate` printed a warning for them.

The first three items returned a behavior to an earlier state, and the fourth set a new convention for manifests.